**History-trimming function fails to compile on TypeScript SDK v1.** It takes any message and swaps in a shorter block list. Nothing about the logic changed, so why the error?

```typescript
const copy: Anthropic.MessageParam = { ...message, content: blocks };
```

In the Anthropic TypeScript SDK v1, `MessageParam` is a union with one type per role, and a system message accepts narrower content than user or assistant messages. Since `message` could be a system message, check its role before replacing the content:

```typescript
const copy: Anthropic.MessageParam =
  message.role === "system" ? message : { ...message, content: blocks };
```

Any code that handles all roles needs the same `role` check before it adds content blocks. It also needs it before reading `clear_at` or `output_config`, which in `beta` exist only on the system type.